An agency hosts spreadsheet-analysis bots for several retail clients and wants a per-client record of sandbox use. Its current approach scans response content for result blocks and counts them by hand.

The Claude API already reports this. Usage of the code execution tool appears in the response's `usage` object, under `server_tool_use`, in the field `code_execution_requests`. It sits beside the token counts:

```json
{
  "usage": {
    "input_tokens": 105,
    "output_tokens": 239,
    "server_tool_use": {
      "code_execution_requests": 1
    }
  }
}
```

The agency can log `usage.server_tool_use.code_execution_requests` together with `input_tokens` and `output_tokens` for each response and total them by client. The value shown is a number of requests, not a duration. Where code execution is charged, meaning requests without `web_search_20260209`, `web_fetch_20260209` or later versions, the bill is based on execution time.